`session.updated` is a partial record, not a snapshot of the whole Claude Managed Agents (beta) session. It is sent when a session update request changes at least one field, and the changed fields are all that it contains. The new values apply on the next turn, so seeing the event does not mean that a turn already in progress uses them.